**A coworker says that to get typed Claude requests in Ruby, the `anthropic` gem will drag `sorbet-runtime` into our bundle. True?**

No. The Anthropic Ruby SDK has no dependency on sorbet-runtime. What it does provide is a comprehensive set of RBI definitions for the Sorbet type checker.

To make request parameters typesafe, build them with the SDK's classes, such as `Anthropic::MessageParam`:

```ruby
anthropic = Anthropic::Client.new
anthropic.messages.create(
  max_tokens: 1024,
  messages: [Anthropic::MessageParam.new(role: "user", content: "Hello, Claude")],
  model: Anthropic::Model::CLAUDE_OPUS_5_6
)
```

Writing the message as a plain hash, `{role: "user", content: "Hello, Claude"}`, is an equivalent request and works, but the hash form is not typesafe.